**Doesn't Claude just apply whichever spend limit is bigger?**

*One of our engineers has an individual spend limit that's lower than his group's limit. I assumed the higher one would win. We're a usage-based Claude Enterprise org.*

That assumption is wrong for individual limits. In Claude Enterprise, a limit set on an individual member always overrides a group limit, and it doesn't matter which of the two is higher. Your engineer is held to his lower individual limit. If his individual limit were above the group's, he would get the higher individual amount instead. Above both of these sits the org-wide limit, which remains the hard ceiling. Group spend limits are relevant only to organizations on usage-based billing.